**Three Kinds of Harm in Grant and RFP Writing**

Anthropic's small-business plugin, kept in the anthropics/knowledge-work-plugins repository on GitHub, includes a skill called grant-rfp-writer for grant applications and responses to requests for proposals (RFPs). Its reference file `gotchas.md` catalogs failure modes that "waste an evening, lose a winnable bid, or put the organization at legal risk," and pairs each one with a bad and a good example.

*Wasted time.* The file ranks one mistake as the most expensive in the whole skill: drafting before the go/no-go, the decision on whether to bid at all. Someone with very few free evenings spends one, often several, on a response the organization was never eligible to submit, and the rejection arrives without the proposal ever being scored.

*Lost bids.* The most common scoring failure, according to the file, is a well-written section that answers something near the requirement rather than the requirement itself. It reads fine and scores badly, and the writer never understands why. The remedy is to re-read the requirement after drafting and check it literally, phrase by phrase.

*Legal risk.* A federal application carries a certification page stating that the submission is true and complete, and false statements carry consequences under the False Claims Act. The file therefore treats invented past performance or outcomes as a legal exposure rather than a writing choice, one that a single sentence can create.

Winning can also do damage. If the organization wins work it cannot deliver, bad performance harms its past performance record, which the file describes as the asset that wins everything afterward. One bad record closes a lot of doors for a small organization, for years.